**Q: I'm new to this plugin. What are BioRender and Owkin doing in Bio-Research, and does it suggest substitutes for them?**

Each one is the included server for its own category in the Bio-Research plugin, part of Anthropic's anthropics/knowledge-work-plugins repository. BioRender is the server for Scientific illustration, which plugin files write as the placeholder `~~scientific illustration`. Owkin is the server for AI research, written as `~~AI research`, and the plugin's README describes it as "AI for biology — histopathology and drug discovery". A placeholder of this kind stands for whatever tool the user connects in that category. As for substitutes, the plugin's CONNECTORS.md lists no other options for either of these two categories.